**Build Log: A TypeScript Wiki Agent on MCP Tools**

*Monday.* Goal for the week: a Claude agent that answers questions from our team wiki, which an MCP server already exposes as tools. I planned a day for an adapter that would translate those tools for the SDK tool runner, the beta helper that runs the call-execute-return loop on the Messages API. The adapter is unnecessary. The TypeScript SDK turns an MCP server's tools into runner tools itself, as do the Python, Java, Go, Ruby, PHP, and C# SDKs.

*Tuesday.* The wiki server sometimes fails mid-session. The runner lets me inspect a tool result before it returns to Claude, through `generateToolResponse()` (other SDK naming: `generate_tool_call_response()`). On an error I can stop early or handle the failure myself. I now stop when the server is unreachable.

*Wednesday.* Wiki pages arrive with navigation clutter. Results can be mutated before they go back, so I transform the output to strip it. On the large style guide, which many later turns depend on, I add `cache_control` for prompt caching.

*Thursday.* Sessions cover several topics, and I want to compact (condense the conversation) exactly when one topic ends. `compactBeforeNextTurn()` does that. It requires `@anthropic-ai/sdk` 0.127.0 or later, so I upgraded. I first reached for the beta `compact-2026-01-12`, which belongs to server-side compaction. This method needs `compact-2026-09-04`.

*Friday.* A colleague wants a Python port. The matching method is `compact_before_next_turn()`, available from `anthropic` 1.7.0 under the same beta. Before deploying either version, we check our model and platform against the Availability section of `https://platform.claude.com/docs/en/build-with-claude/compaction-on-demand`.